**An agency with several email domains on Claude for Government**

An agency whose staff use addresses at two or three different domains can verify all of them in a single Claude for Government tenant and still manage everything through a single set of admin portals. It cannot share one verified domain between two tenants. To sort the people from those domains into organizations within the tenant, tenant administrators rely on routing rules, which decide which organization a person joins.